The lead of a small engineering team is asked by a new hire whether he may add a plugin that puts animated backgrounds behind his chats in Claude Desktop. She has never heard of the company that makes it and wants to know whether anyone has checked who they are.

The plugin is Backdrop, made by BasaltLabs, and its Claude marketplace listing shows the developer tier "Verified". The listing explains the term this way: "Verified plugins come from developers whose identity Anthropic has verified." So the Verified tier on Backdrop tells her that Anthropic has confirmed the identity of its developer. She can see both details, the Verified tier and "Made by BasaltLabs", on the plugin's marketplace page.